While wiring a product-description writer for an online furniture shop to Claude on Amazon Bedrock, a Java developer finds two similarly named classes and can't tell which to pick. Both come from one Anthropic Java SDK dependency, `com.anthropic:anthropic-java-bedrock`, installed beside `anthropic-java` at the same version. Each class is a backend, the platform-specific object passed to the client, and the choice depends on the Bedrock endpoint the application targets.

- The `bedrock-mantle` endpoint takes `BedrockMantleBackend.fromEnv()` or `BedrockMantleBackend.builder()`.
- The `InvokeModel` API on the `bedrock-runtime` endpoint takes `BedrockBackend.fromEnv()` or `BedrockBackend.builder()`.

The shop's team has settled on `InvokeModel`, so the developer passes the second class to `.backend()`:

```java
AnthropicClient client = AnthropicOkHttpClient.builder()
    .backend(BedrockBackend.fromEnv())
    .build();
```

A team targeting `bedrock-mantle` would write `BedrockMantleBackend.fromEnv()` in that line instead.